Where does the access token for an MCP server go when building with Managed Agents? It does not go in the agent definition, since an agent's MCP server declaration carries no authentication. Credentials for an MCP server's URL reach the run through the session, which attaches one or more credential stores containing them. That store is called a vault. In the Claude PHP SDK's beta namespace, the agent lists the server under `mcpServers`, and the session names its vaults under `vaultIDs`.